Streaming thinking summaries, the Claude API feature that shows a summary of Claude's reasoning as it arrives and then the answer, is supported on twenty models: `claude-fable-5-2`, `claude-mythos-5-2`, `claude-fable-5-1`, `claude-mythos-5-1`, `claude-fable-5`, `claude-mythos-5`, `claude-mythos-preview`, `claude-opus-5-6`, `claude-opus-5-5`, `claude-opus-5`, `claude-sonnet-5-6`, `claude-sonnet-5-5`, `claude-sonnet-5`, `claude-haiku-5-5`, `claude-haiku-4-5-20251001`, `claude-opus-4-8`, `claude-opus-4-7`, `claude-opus-4-6`, `claude-sonnet-4-6` and `claude-opus-4-5-20251101`.